**Questions about what the user sees and what the history keeps**

The example Python chatbot client in the Model Context Protocol (MCP) docs (2026-07-28 version) prints text for the user and separately stores the conversation in `self.messages`, which it sends to Claude through the Messages API. It uses the Python MCP SDK 2.4.0 or higher.

**Is a truncated reply saved?** No. A `stop_reason` (the field that explains why Claude stopped) of `max_tokens` marks a reply that was cut off. The user sees the partial text with a note that it is incomplete, and the conversation does not retain it.

**What remains after a refusal?** When `stop_reason` is `refusal`, Claude has declined to answer. The client says so and takes the query out of the conversation.

**Does Claude hear about a result that breaks the tool's output schema?** It does not. `call_tool` raises an error that is not an `MCPError`, the query ends there, and the error is displayed to the user.

**What happens to the history when `process_query` raises?** The chat loop saves `history_length = len(self.messages)` ahead of each query. On an exception it rolls back and prints the error, then prompts again:

```python
except Exception as e:
    del self.messages[history_length:]
    print(f"\nError: {str(e)}")
```

A follow-up therefore does not carry the failed query along.

**Where does a line such as "returned 4 items" come from?** A tool result's `structured_content` is data meant for direct use by the application. The client tests `isinstance(result.structured_content, list)` and, when that holds, adds the number of items to the text it prints.